**Resource shapes in the Zoom Phone API: billing accounts, blocked lists, call handling and call queues**

The partner-built Zoom plugin in Anthropic's knowledge-work-plugins repository includes an endpoint inventory for Zoom Phone at `skills/rest-api/references/phone.md`. It groups endpoints by tag, a named category of operations, and gives each endpoint an HTTP method, a path under the base URL `https://api.zoom.us/v2`, and an operation ID, the name that identifies that operation. Four tags show how differently a resource can be shaped.

Billing Account is the simplest, because both of its endpoints only read. GET `/phone/billing_accounts` (`listBillingAccount`) returns the list of billing accounts, and GET `/phone/billing_accounts/{billingAccountId}` (`GetABillingAccount`) returns the details of one.

Blocked List has five operations split between a collection path and an item path. On `/phone/blocked_list`, GET lists (`listBlockedList`) and POST creates (`addAnumberToBlockedList`). On `/phone/blocked_list/{blockedListId}`, GET reads (`getABlockedList`), PATCH updates (`updateBlockedList`) and DELETE removes (`deleteABlockedList`).

Call Queues follows the same five-part pattern at its core, although the tag holds 17 operations altogether. The collection `/phone/call_queues` accepts GET (`listCallQueues`) and POST (`createCallQueue`). The item `/phone/call_queues/{callQueueId}` accepts GET (`getACallQueue`), PATCH (`updateCallQueue`) and DELETE (`deleteACallQueue`).

Call Handling departs from that pattern. Its settings belong to an extension, so every path begins with `/phone/extension/{extensionId}`. A GET on `/phone/extension/{extensionId}/call_handling/settings` (`getCallHandling`) reads the settings. The three writes all go to the longer path `/phone/extension/{extensionId}/call_handling/settings/{settingType}`: POST adds a setting (`addCallHandling`), PATCH updates it (`updateCallHandling`) and DELETE deletes it (`deleteCallHandling`). Here even the POST names the setting type in its path.